**I'd like to save some effort and let my whole `inference` namespace on EKS use one Claude API federation rule. How do I wildcard it, and is it a bad idea?**

Add a trailing `*`. In a Workload Identity Federation rule, that character turns `subject_prefix` into a prefix match, so `system:serviceaccount:inference:*` matches the `sub` claim of any service account in the `inference` namespace.

Whether it is wise depends on one test: should every Kubernetes service account in that namespace map to the same Anthropic service account? Loosen the rule only when the answer is yes. Otherwise pin the exact `system:serviceaccount:<namespace>:<name>` value with no `*`, for example `system:serviceaccount:inference:inference-worker`.